**My drift check compares the `checksum` of the Claude Desktop configuration between runs. That should catch any change, right?**

It will miss one kind. The `checksum` that the Admin API returns from `/v1/organizations/desktop_config` is a digest of `config` and `group_settings` as returned, and it leaves out `status`. If someone switches the configuration from `active` to `disabled`, or back, and touches nothing else, the checksum won't reflect it. Compare `version` instead: it is an integer that increases with every change. With a read saved as `desktop-config.json`, you can pull the number out like this:

```bash
jq '.version' desktop-config.json
```

A higher number than on your previous run means the configuration changed in between.